The network team at Malik's university permits only port 443 between the runner subnet and the VM hosting the proxy for Claude Code sessions. Malik assumes that such a low port means running the whole service as root.

The self-hosted Agent Proxy doesn't need root. For a port below 1024 under systemd, he grants one capability by running `sudo systemctl edit agent-proxy` and adding:

```
[Service]
AmbientCapabilities=CAP_NET_BIND_SERVICE
Environment=SELF_HOSTED_AGENT_PROXY_LISTEN_ADDR=:443
```

The second line moves the listener, where runners and sessions connect, from its default of `:8080`. Malik then restarts the proxy. A listener that isn't on a loopback IP address needs TLS, so he also needs either a listener certificate and key or a TLS terminator in front.